**We're on Claude Sonnet 4.6 with Priority Tier. If we move to Claude Sonnet 5, does everything we use come along?**

Priority Tier does not. It isn't available on Claude Sonnet 5 (`claude-sonnet-5`), so any traffic that depends on it needs a decision before you migrate. That is the single exception in the feature set: Claude Sonnet 5 otherwise supports the same tools and platform features as Claude Sonnet 4.6. Feature parity doesn't mean your requests carry over untouched, though. On Claude Sonnet 5, manual extended thinking and non-default values for `temperature`, `top_p`, or `top_k` each return a 400 error, so review those settings too.